**Runbook: an application has reached its Claude API rate limits**

*Symptom:* the application needs to make more requests than the account's rate limits allow.

**Step 1. Identify the usage tier.** Claude API rate limits vary by tier.

- Start has entry-level limits for getting started.
- Build has increased limits for growing applications.
- Scale has the highest standard limits and is meant for production workloads.

**Step 2. Collect usage figures.** The Claude Console provides usage tracking. Anthropic bills on actual monthly usage, in USD, with credit card and invoicing as payment options, so monthly numbers describe both the load and the spend.

**Step 3. If the account is already on Scale, contact sales.** Limits beyond the Scale tier are not a standard offering and go through Anthropic's sales team. Enterprise customers can email sales@anthropic.com or contact sales from the Claude Console.

**Step 4. Decide what else to raise.** Enterprise discussions can cover custom rate limits, volume discounts, dedicated support and custom terms.

*Do not assume a higher tier lowers the price.* All standard usage tiers pay the listed model prices: Claude Sonnet 5.6 input costs $2 per million tokens on Start, Build and Scale alike. Volume discounts might be available to high-volume users, but they are negotiated case by case, so a forecast should keep list prices until an agreement exists. Academic and research discounts might also be available.